A team writing Rust, Go, Python, or TypeScript can have Claude Code look up definitions and references through a language server rather than by scanning files. Two pieces are needed. One is the language's language server binary, which each developer needs on their own machine. The other is the code intelligence plugin for that language, found in the official Claude Code plugin marketplace, which covers other common languages besides these four.